**`limit` on List External Storage**

`limit` is an optional numeric query parameter of the Claude API's beta List External Storage endpoint (`GET /v1/organizations/external_storage`). It sets how many results appear on each page of the response. When it is omitted, the page size is 20. The smallest allowed value is 1 and the largest is 1000. This request asks for pages of 100 entries:

```
GET /v1/organizations/external_storage?limit=100
```